An analyst at a consultancy wants to group her firm's Claude activity by what it touched, and to link each chat or document to its project. Claude Enterprise audit logs support this through the entity `type` (an `AuditEntityType` value) in `entity_info` and the metadata that goes with it:

- `account`: `email_address`
- `invite`: `role`
- `chat_project`: `is_private`, the project's visibility
- `chat_project_document`: `project_uuid`
- `chat_conversation`: `project_uuid`, if the conversation is part of a project
- `file`: no metadata
- `sso_connection`: `connection_type`, `state` and `domains`

She can group rows by these seven types, then use `project_uuid` to tie knowledge base documents and conversations to their project. A conversation can also be standalone, in which case there is no project to link it to.